**Required telemetry variables for Claude Code**

`CLAUDE_CODE_ENABLE_TELEMETRY`, `OTEL_METRICS_EXPORTER` and `OTEL_EXPORTER_OTLP_ENDPOINT` are the three required environment variables that Anthropic's `claude-code-monitoring-guide` troubleshooting guide says to verify when Claude Code metrics are missing. The first should be 1, the second should be `otlp`, and the third should be the endpoint of the OpenTelemetry (OTEL) collector. The guide also tests with `curl` whether that OTLP endpoint is accessible.

```bash
echo $CLAUDE_CODE_ENABLE_TELEMETRY  # Should be 1
echo $OTEL_METRICS_EXPORTER          # Should be otlp
echo $OTEL_EXPORTER_OTLP_ENDPOINT    # Should be your collector endpoint
curl -v http://localhost:4317
```